**Chatbots, document tools and context-keeping systems**

A chatbot resends the earlier turns of a conversation with each new message. A document analysis tool sends the same document along with several requests. Any system that maintains conversation context repeats text in a similar way. All three send Claude overlapping content in quick succession, so the work done on that content can be stored once and reused. When such applications run on Claude with Amazon Bedrock, the feature that serves them is prompt caching.